**Giving every user a skill at once in Claude**

To put a skill in front of all users of a Claude Team or Enterprise organization right away, an owner starts from either a packaged file or a name and description. A skill that already exists as a .zip containing SKILL.md goes in through "Upload a skill". A new one is made through "Create a skill" by entering its name and description and clicking "Create". Both options appear under the "Add" button in Organization settings > Plugins & skills.